**Q: If the website privacy policy is up to date, the policy-monitor sweep has nothing else to compare against, right?**

That is mistaken. The policy-monitor skill, part of the privacy-legal plugin in Anthropic's claude-for-legal GitHub repository, treats sector-specific notices as in scope. Its reasoning is that federally regulated practices require a separate sectoral notice, and the website policy does not substitute for one. The skill reads the `## Regulatory footprint` section of the plugin's config, which lists the regimes that apply to the team. When that section names a sectoral regime such as GLBA, HIPAA, FERPA or COPPA, the sweep diffs actual practice against that regime's notice in addition to the website policy. If no such notice has been configured, the sweep flags its absence.